The breakout rooms example for the Zoom Windows Meeting SDK is a guide in the meeting-sdk skill of the partner-built Zoom plugin, a Claude plugin kept in the GitHub repository anthropics/knowledge-work-plugins. It shows how to manage breakout rooms and closes with a complete C++ workflow example made of four handlers: `OnInMeeting`, `OnCreatorRoleReceived`, `OnRoomsCreated` and `OnAttendeeRoleReceived`. The guide states that it is based on Zoom Windows Meeting SDK v6.7.2.26830.